**Who triggers the permission message my channel sends out?**

*New to this. My Claude Code channel sends chat replies and also approval prompts. I figured Claude decides to send both of them. Is that how it works?*

Two different parts of the system are involved. In Claude Code's TypeScript `webhook.ts` example channel (an MCP server bridging HTTP and a session), Claude calls the `reply` tool handler when it has a conversational response. Approval prompts come from Claude Code itself, which invokes the `PermissionRequestSchema` notification handler when a permission dialog opens. Claude doesn't make that call.

```ts
const PermissionRequestSchema = z.object({
  method: z.literal('notifications/claude/channel/permission_request'),
  params: z.object({
    request_id: z.string(),
    tool_name: z.string(),
    description: z.string(),
    input_preview: z.string(),
  }),
})
```

You register it with `mcp.setNotificationHandler`, and the server opts in through the `claude/channel/permission` capability. Channels are in research preview and need explicit enabling in Team and Enterprise organizations.